**`/archive_files` endpoints in the Zoom Meetings API**

`/archive_files` is the path prefix for three operations under the Archiving tag of the Zoom Meetings API, as inventoried by the partner-built Zoom plugin in anthropics/knowledge-work-plugins. One lists archived files, one gets archived file statistics, and one updates an archived file's auto-delete status. The last column below is each operation ID, the name the OpenAPI document gives the operation.

```
GET    /archive_files              listArchivedFiles
GET    /archive_files/statistics   getArchivedFileStatistics
PATCH  /archive_files/{fileId}     updateArchivedFile
```